**One master toggle for everything that touches the internet?**

*New admin, so bear with me! I'd like to review web search and our MCP connector use in the Claude Console. Does the switch about image and PDF links cover those as well?*

It doesn't. **Allow images and PDFs by URL** governs images and PDFs sent with a `url` source, meaning a reference to a file hosted online. Web search, web fetch, and the MCP connector each have their own setting. You will find them on the same **Capabilities** page of the Claude Console (platform.claude.com/settings/capabilities), so review each one there individually.

The URL setting itself is on by default and exists only on the Claude API, Claude Platform on AWS, and Claude Models on Google Cloud (Anthropic managed).